**I'm an org Owner. Which setting turns on our federated AWS role for direct messages with @Claude?**

There isn't one. No setting enables Claude Tag's federated connections in personal sessions, and a direct message with `@Claude` is a personal session.

Federated connections (a gateway, AWS role, Google Cloud identity, or authorization server connected through **Federated agent access**) work only in agent sessions, such as a Slack channel. There Claude acts under your organization's agent identity, which is what the token names. A personal session runs under a person's own account, so it has no agent identity for the token to name. To use the AWS role, ask Claude from a channel where the connection applies.